An IT administrator at a logistics firm is asked to connect several scheduled agents to outside tools, and he wants each one to reach only what its task calls for. Managed vaults in Claude Managed Agents (beta) address this. A vault protects the credentials that agents use to log in to outside services, including OAuth access and refresh tokens, API keys and personal access tokens. Shahboz Ibragimov of Anthropic's Japan team explained in an October 16, 2026 post how he applies them to his sales agents. Each agent's deployment uses only the vaults its job needs. The agent never sees the credentials themselves. If he wants to cut an agent off, he says he can revoke access in one step.